Prompt caching on Claude Mythos 5 has three prices, each stated per million tokens (MTok). A 5-minute cache write costs $12.50 / MTok, a 1-hour cache write costs $20 / MTok, and a cache read costs $1 / MTok. The read price equals 10% of the $10 / MTok base input price of Claude Mythos 5. Other Claude models can have a different read percentage.